**Q: Our platform team runs an observability stack. If we export Claude's OpenTelemetry data into it, can we skip the Compliance API?**

No, not if you need a record of content. In a Claude Enterprise rollout, OpenTelemetry export sends operational telemetry to your observability stack: usage patterns, performance, and on some surfaces conversation content. It tells you how Claude is running. The Compliance API tells you what was said, and it is the record to rely on for content.

OpenTelemetry is the optional piece, complementary to the Compliance API. Since your platform team already operates the stack, setting up the export is a routing task for them. Tell them that Cowork's export includes prompt content by default.